**Q: I'm fairly new to Claude Code and liked having a stronger model weigh in on hard problems. Once the advisor is off, how do I get that kind of second opinion?**

Ask Claude to use a subagent with the stronger model. Anthropic gave this advice in its December 21, 2026 changelog entry, which announced that Claude Code's experimental advisor, the feature that adds a second model's input, would turn off starting January 5, 2027 for use through Anthropic's own API and apps, except Claude Enterprise in AWS Marketplace. Anthropic's wording was: "If you still want a second opinion from a stronger model, you can ask Claude to use a subagent with that model." Anthropic also said that most tasks no longer need a second model's input, because models have become much more capable since the advisor was introduced.